Claude Code, released by Anthropic in 2025, attracted more non-technical users than the company expected. In its article "How people are using Claude Cowork," Anthropic said it was surprised at how many such people started experimenting with the tool. Some had never opened the terminal before, yet they used Claude Code to create agents that organized folders, deduplicated files and wrote spreadsheet formulas.